**`client.rewind_files()` during the stream (Python)**

In the Python Claude Agent SDK, `rewind_files()` on a `ClaudeSDKClient` restores files to a checkpoint and can be called while messages are still arriving. Enable checkpointing, pass `replay-user-messages` so that checkpoint UUIDs appear in the stream, then rewind inside the `receive_response()` loop and `break`. The `acceptEdits` mode approves file edits without prompting. Replace the undefined `your_revert_condition` with your own check.

```python
options = ClaudeAgentOptions(
    enable_file_checkpointing=True,
    permission_mode="acceptEdits",
    extra_args={"replay-user-messages": None},
)
safe_checkpoint = None

async with ClaudeSDKClient(options) as client:
    await client.query("Refactor the authentication module")
    async for message in client.receive_response():
        if (
            isinstance(message, UserMessage)
            and message.uuid
            and message.tool_use_result is None
            and message.parent_tool_use_id is None
        ):
            safe_checkpoint = message.uuid
        if your_revert_condition and safe_checkpoint:
            await client.rewind_files(safe_checkpoint)
            break
```